**Manage plugins** is the entry in the Claude Desktop Code tab for enabling, disabling, or uninstalling plugins, the reusable packages that extend Claude Code. When the **+** menu next to the prompt box shows **Plugins**, reach it by selecting **Plugins > Manage plugins**. A local session offers another route to the same tasks: click **Customize** or **Plugins** in the sidebar.